Fields that belong to different variants can appear side by side in one Anthropic Go SDK response type, for instance a dog-only `DogBreed` next to a cat-only `CatBreed` and a shared `Owner`. That mix signals a response union: the SDK merges every possible field of the object variants into a single flattened struct with its own `JSON` metadata. Any primitive alternatives join that struct as `Of`-prefixed fields carrying the tag `json:"...,inline"`.

```go
// animal is an illustrative AnimalUnion
fmt.Println(animal.Owner.Address.ZipCode) // field from Dog and Cat
fmt.Println(animal.DogBreed)              // field from Dog
fmt.Println(animal.CatBreed)              // field from Cat
```